The Zoom plugin's pre-built video UI guide, part of Anthropic's knowledge-work-plugins repository, gives five security best practices for apps built on the Zoom Video SDK UI Toolkit. First, never expose the Video SDK Secret in frontend code. Second, always generate the JWT, the signed token used to join a session, on the server using that secret. Third, set an appropriate JWT expiration, with 1-2 hours being typical. Fourth, validate user identity before generating tokens. Fifth, use HTTPS for production deployments.